Three services at a parking-payments startup call Claude, each written in a different programming language. The developer who maintains them keeps a browser window of SDK pages per language and pastes excerpts into her coding sessions.

The Claude API skill replaces that routine. It is an open-source Agent Skill, meaning a package of instructions and resources that Claude uses when relevant. It gives Claude up-to-date API reference material, SDK documentation, and best practices for eight programming languages.

There are two ways to get it. Claude Code comes with the Claude API skill bundled, so she already has it there. It can also be installed from the skills repository at https://github.com/anthropics/skills, where Anthropic publishes its open-source Skills. It is distinct from the pre-built document Skills (PowerPoint, Excel, Word, PDF), which are not available in Claude Code.